**Q: First event in my Claude API stream has no text in it. Bug?**

No, an empty first event is expected. The event that opens a streaming response from the Claude API is `message_start`, and it contains a Message object whose content is empty. The actual output arrives afterward, in the start, delta and stop events that the stream sends for each content block, so keep reading past the opening event and collect the deltas. The stream is finished when `message_stop` arrives. This description of `message_start` dates from the Claude Cookbook's retrieval augmented generation (RAG) guide of July 2, 2024, which was recorded on older Claude 3 models.